**A missing database client, again**

Elena's service needs a database client to run its tests. Each time she starts a new Slack thread with Claude, she types out the setup steps by hand, because the tool isn't present.

Claude Tag runs every session in an isolated sandbox with a standard set of preinstalled tools, and each thread gets its own sandbox. When a GitHub repository needs something the standard set doesn't include, such as a language runtime or a database client, the fix is to add the install commands to the repository's `CLAUDE.md`, the instructions file at the repository root. The file loads on the turn after Claude clones the repository, and Claude runs the commands when its work needs them. Elena needs write access to edit the file, and her edit reaches every session in that repository, from any channel.